**Q: Can Claude Code think through the design with Opus and then write the code with Sonnet, without me flipping models by hand?**

That is what the `opusplan` model alias does. While you're in plan mode it uses `opus` for complex reasoning and architecture decisions. When you move to execution mode it changes to `sonnet` automatically for code generation and implementation.

```
/model opusplan
```

There is a size limit to watch in long sessions. Plan mode uses `opus` only up to 200K tokens of conversation; beyond that point it plans with `sonnet` as well. Running `/compact` lets you plan with `opus` again.